A support-ticket classifier built on the Claude API keeps failing during busy periods because the service is at capacity. Its developer could route the tickets to another model such as Haiku, which often carries less load. Other options are to place incoming tickets in a request queue or to distribute the calls across more time. Each failed call should also be retried with progressively longer waits (exponential backoff). These are the remedies for HTTP 529, whose error type is `overloaded_error`.